The brief-section-drafter skill in Anthropic's claude-for-legal repository has a conflicts gate that it labels unbypassable. Before drafting, Claude is told to look for the matter slug, the identifier of the matter at hand, in `~/.claude/plugins/config/claude-for-legal/litigation-legal/matters/_log.yaml`. If the matter is missing, Claude must refuse and route the user with this message:

> "I don't see [matter slug] in the matter log. Run `/litigation-legal:matter-intake` first so the conflicts check runs and the matter workspace is set up. I won't draft substantive work product on a matter that hasn't been intaken — the conflicts check is the gate."